**Q: How do I break our Claude Console costs down by individual, and what does "No user" mean when I do?**

On the Console's Cost page or Usage page, pick **User** in the **Group by** control, and each person's usage is listed separately. Your role has to be one with visibility into every member and every workspace for this grouping to be available; Admin is one such role.

**No user** is the label for usage that doesn't belong to a person. A service account's usage is a typical case. Don't mix it up with **No API key**, a different entry that includes Claude Code usage by developers who signed in without a key.